**Someone clicked our "link your organization" button in staging, got turned away, and our app logged `access_denied`. Did we break the OAuth setup?**

Check the **Test users** list first. A Linked billing app (beta on the Claude API) that isn't live accepts links only from people on that list. The approval page, where a person approves the link, refuses anyone else, and if that person goes back to your app, your app receives `access_denied`. To let them in, open the app from the OAuth apps page in the Claude Console, add the email address of their Claude account to **Test users** on the **Settings** tab, and click **Save changes**. Each app keeps its own list, so add them to the right app.